**Will adding an explicit adaptive `thinking` field affect my caching?**

*We call Claude Sonnet 5.6 with no `thinking` field today. I'd like to spell it out for readability, but I'm nervous that it counts as a different request.*

You can add it safely. Claude Sonnet 5.6 thinks by default, and on any such model the Messages API treats this field as equivalent to omitting it, for behavior as well as for caching:

```json
{"thinking": {"type": "adaptive"}}
```

Either way you get adaptive thinking, in which Claude determines whether and how much to think.

The equivalence applies to models that think by default. On Claude Opus 4.8, for instance, thinking is off when the field is absent, so adding `"adaptive"` there turns thinking on.